The PowerPoint XML Reference of the pitch-deck skill in anthropics/financial-services has a list headed "NEVER use direct XML for", with three entries. Tables must not be created from scratch in XML, because relationship management is error-prone and will likely corrupt the file. Initial shape creation is excluded because of the risk of shape ID collisions. The last entry covers anything that can be accomplished with the python-pptx library.